**`shouldQuery` on `SDKUserMessage`**

`shouldQuery` is an optional field that version 0.2.110 of the Claude Agent SDK for TypeScript added to `SDKUserMessage`. Setting it to `false` appends the user message without triggering an assistant turn:

```ts
shouldQuery: false
```

Version 0.2.110 also fixed a bug in which messages marked this way wrongly triggered auto-title generation, prompt suggestions and `UserPromptSubmit` hooks.